**`--setting-sources` and plugins enabled in an `--add-dir` directory**

`--setting-sources` chooses which setting sources a Claude Code session loads. In the CLI, `user`, `project`, and `local` are all on by default. The flag also decides whether Claude Code reads an `enabledPlugins` entry of `true`, which turns a plugin on, from a directory passed with `--add-dir`. A `true` in that directory's `.claude/settings.json` is read only when `project` is on. A `true` in its `.claude/settings.local.json` is read only when both `project` and `local` are on.